**We've got three projects going: one with RNA plus protein, one with only chromatin accessibility, and one with RNA plus ATAC together. Which models does the scvi-tools skill suggest?**

Each of those has its own row in the model selection guide of the scvi-tools skill, which ships in Anthropic's Bio-Research plugin.

| Your data | Model | Primary use case |
|---|---|---|
| CITE-seq (RNA+protein) | totalVI | Multi-modal integration, protein denoising |
| scATAC-seq | PeakVI | Chromatin accessibility analysis |
| Multiome (RNA+ATAC) | MultiVI | Joint modality analysis |

The RNA-plus-protein project calls for totalVI, which both integrates the modalities and denoises the protein signal. The project with single-cell ATAC-seq alone goes to PeakVI. Where RNA and ATAC come together as multiome data, the guide names MultiVI to analyze the two modalities jointly.